A language-learning app's tutor agents record student progress in memory store files. The app runs self-hosted Claude Managed Agents on Docker Compose. Sessions have finished ahead of an upgrade, and the developer is ready to shut everything down at once.

Idle sandboxes first need time to save their memory store files. Wait 1 minute longer than `CMA_SANDBOX_MAX_IDLE` in the old `.env`. By default, the wait is 2 minutes.

Then go to the old Compose directory and stop the sandboxes:

```bash
docker compose stop sandbox
```

A stack that uses the egress gateway adds `cma-egress` to the command:

```bash
docker compose stop sandbox cma-egress
```

Leave the rest of the stack running. The next step in the upgrade is the database backup, and it needs the stack's database to be up.